An error reply to a Claude API tool call needs the call's identifier, and a call whose JSON broke the parser mid-stream never received a finished block to take one from. Sending the identical `messages` again is therefore the recovery in Python. The retries are capped per turn: count consecutive failures, give up once the count passes 2, and clear it when a turn gets through. The trigger for this path is the `ValueError` that the SDK raises during stream iteration.

```python
# body of a `while True:` loop; json_retries starts at 0
try:
    with client.messages.stream(model="claude-opus-5-6", max_tokens=64000,
                                tools=tools, messages=messages) as stream:
        for event in stream:
            if event.type == "input_json":
                print(event.partial_json, end="", flush=True)
        response = stream.get_final_message()
    json_retries = 0
except ValueError:
    json_retries += 1
    if json_retries > 2:
        raise
    continue
```